Claude Opus 4.8 supports async tools in Claude Managed Agents on the Claude API, Claude Models on Google Cloud (Anthropic managed), and Claude Platform on AWS. It is the only 4.x model listed for the feature; every other listed model has a version number of 5 or higher. Async tools are in beta on these platforms and let an agent keep working and reply to messages while its tool calls run.